**Q: Apart from dollar size, what else triggers escalation in the reconciliation skill of Anthropic's finance plugin?**

Age and trend both do. Among the example thresholds in the reconciliation skill of Anthropic's finance plugin, a reconciling item older than 60 days gets supervisor follow-up, and an item older than 90 days gets controller or management review. A growing trend that lasts 3 or more consecutive periods triggers a process improvement investigation. These figures are illustrative, and the skill tells each organization to set its thresholds according to its own materiality level and risk appetite. Under the examples as written, a small item open for 70 days would reach a supervisor because of its age alone.